**`cp -a`, `rsync -H` and `mv` with hard-linked files in Cowork**

In a folder connected to a Cowork session, `cp -a`, `rsync -H`, and `mv` from outside the folder report an error when the folder being brought in holds hard-linked files. The resulting copy has only one name of each hard-linked file. Extracting an archive that holds hard links has the same outcome. Use one of these instead:

```
cp -r
rsync         # without -H
```